**The `slack_grid_channel.slack` block**

`slack_grid_channel.slack` is a nested block within `sources`, the schema of the `anthropic_beta_claude_tag_slack_workspace` Terraform resource that reports which settings level a value comes from. It contains two read-only strings. `channel_id` is Slack's identifier for the channel and starts with `C` or `G`, such as `C0456EFGH`. `workspace_id` is Slack's identifier for the workspace the channel is in and starts with `T`, such as `T0123ABCD`. The resource is part of the Anthropic Terraform provider.

```text
sources.environment_id.slack_grid_channel.slack.channel_id
sources.environment_id.slack_grid_channel.slack.workspace_id
```